**Q: Could someone show the full Messages call in C# that gets a summary of a PDF already stored through the Claude Files API? I can't work out how the file and my instruction fit in one message.**

They go in as two content blocks of the same user message: a document block that points at the file, followed by a text block with the instruction. Below, `client` is an `AnthropicClient` and `meta` is the `FileMetadata` returned by `client.Files.Upload`.

```csharp
var message = await client.Messages.Create(new MessageCreateParams
{
    Model = "claude-opus-5-6",
    MaxTokens = 1024,
    Messages =
    [
        new UserMessageParam
        {
            Content = new List<ContentBlockParam>
            {
                new DocumentBlockParam { Source = new FileDocumentSource { FileID = meta.ID } },
                new TextBlockParam { Text = "Summarize this document." },
            },
        },
    ],
});
```

`FileDocumentSource.FileID` identifies the PDF for `claude-opus-5-6`. No beta header is involved on SDK 12.41.0 or later. The request fails if the file has expired.